A financial journalist is preparing a piece on how a stock market benchmark has moved over time and which securities relate to it. Before adding anything to Claude, he wants to see whether MSCI's offering has tools aimed at benchmark figures.

The MSCI Connector, listed in the Claude marketplace, names index research as one of the areas it spans, and six of its 24 tools are named for index data:

```
get_index_dashboard
search_index_indexes
search_index_datapoints
search_index_securities
fetch_index_data
fetch_index_timeseries
```

Three of the names begin with `search` and end in indexes, datapoints and securities. Two begin with `fetch` and end in data and timeseries, and one begins with `get` and ends in dashboard. For his story, `fetch_index_timeseries` and `search_index_securities` are the names closest to his two questions. MSCI describes access as entitlement-based, so what he can reach depends on his entitlements.